**Won't a changing clock in the prompt wreck my Claude prompt cache?**

*I figured I'd overwrite the old time on each turn, but then the prompt differs every request and caching is gone.*

Don't overwrite it. In the elapsed-time technique that Anthropic measured on the Claude API with Claude Opus 5.5, each new clock, such as `[elapsed 252s]`, is added to the end of the newest `user` message, and all earlier clocks remain where they were written. The system prompt doesn't change either. As a result, the cached prefix, meaning the earlier part of the prompt that prompt caching has stored, still matches on the next request.

For a multi-agent team, use one shared clock: the lead agent and all of its helpers read the same elapsed time.